At a logistics startup, tech lead Aisha keeps seeing changes that are clean but miss part of the ticket, or that ignore the team's written conventions. A diff alone shows neither the ticket nor the style guide.

Two optional connectors extend the code-review skill in Anthropic's Engineering plugin (repository anthropics/knowledge-work-plugins) to cover these gaps. When a project tracker connector is connected, shown in the skill by the placeholder `~~project tracker`, the skill links findings to related tickets and verifies that the pull request addresses the stated requirements. When a knowledge base connector is connected, shown as `~~knowledge base`, the skill checks changes against team coding standards and style guides.

Each addition depends on its own connector. Aisha connects both tools and then runs `/code-review` with the pull request URL.